**Our Claude API spend keeps climbing because every step runs on a frontier model. I figure the only fix is to downgrade the entire pipeline and live with weaker results. Right?**

Downgrading everything is not your only option. You can combine models instead: a multimodel strategy keeps a frontier model in the system and pairs it with a lower-cost Claude model. Cost is the purpose of that design, because the split puts most of your tokens on the lower rate.

You can structure it as an executor that escalates only the hard decisions to an advisor, or as an orchestrator that hands bulk work to lower-cost workers. To judge the tradeoff between performance and cost, build benchmark tests for your use case and run them with your actual prompts and data.